**I pass several documents to Claude at once. How can my app tell which one backs a given claim?**

Look at `document_index` and `document_title` on the citation. Both fields appear in every citation type the Claude Messages API returns: `char_location` for plain text, `page_location` for PDFs and `content_block_location` for custom content documents made of your own text blocks. Numbering starts at 0, so the first document is index 0 and the second is index 1. For example:

```json
{
  "type": "page_location",
  "cited_text": "Water is essential for life.",
  "document_index": 1,
  "document_title": "PDF Document",
  "start_page_number": 5,
  "end_page_number": 6
}
```

This citation points to the second document, titled "PDF Document".